**Multiple primary and key secondary endpoints in the clinical-trial-protocol skill**

Anthropic's clinical-trial-protocol skill extends protocol Section 9.1, Statistical Hypotheses, beyond the case of one primary endpoint. If a trial has multiple primary endpoints, the drafted protocol states hypotheses for each of them and specifies a multiplicity adjustment. If formal testing is planned for key secondary endpoints, their hypotheses are stated as well, along with whether that testing is conditional on the primary endpoint reaching significance.